**The curl install script and its three platforms**

The `ant` install script sets up the Claude command-line tool on macOS, Linux and Windows Subsystem for Linux (WSL):

```bash
curl -fsSL https://platform.claude.com/install/ant.sh | sh
```

Windows users can get the CLI by running this command inside WSL. One condition follows for them: if the CLI sign-in is done within WSL, code that calls the Claude API must run there too, or it will not find the sign-in.